**After my script creates a Claude Tag bundle, what comes back, and which part should I store?**

Store the `id`. The Claude Tag API, in beta for organizations on a Claude Enterprise plan, answers a create-bundle request with an object whose `type` is `"bundle"`. It also holds `id`, `display_name`, `description`, `instructions`, `created_at` and `updated_at`:

```json
{
  "type": "bundle",
  "id": "capp_011CZkZjLP1cWxj5EtMmdgbq",
  "display_name": "Support tools",
  "description": "Billing and status lookups for the support team",
  "instructions": null,
  "created_at": "2026-12-20T17:04:11Z",
  "updated_at": "2026-12-20T17:04:11Z"
}
```

Later requests for that bundle put the `id` in the URL. Saved as `BUNDLE_ID`, it gives you `/v1/organizations/claude_tag/bundles/$BUNDLE_ID` for renaming and `/v1/organizations/claude_tag/bundles/$BUNDLE_ID/credentials` for adding a credential.